A language-tutoring startup runs lesson-planning agents on a self-hosted Managed Agents server. The founder turns on automatic session reviews, and the page immediately reads "Last check couldn't start".

In risk detection, that message means the server's setup stopped the check. One example is `inference.provider` being set to `gateway`. The server log states the actual reason, so that is where to look. On Docker Compose:

```
docker compose logs migrate cma-server
```

The risk detection availability details are the reference to compare the setup against.

The same problem looks different on a server with history. If an earlier check completed, the page shows **Failed** in place of "Last check couldn't start". The tooltip on the **Failed** label can say that the server's setup stopped the check, and in that case the founder again finds the reason in the server log.